A progress bar on a weather-app company's internal site is stuck below 100 percent. It divides passing Claude security items by all items, and the entry for permitted invitation domains never passes, even after an administrator vouched for it.

That entry, `allowed_invite_domains`, is an information-only control in Security posture. It has no recommended value to be measured against, so it is reported without being rated. Its result is `descriptive`, and an attestation (a person's recorded statement about the control) does not change that. The same `descriptive` result goes to controls that do not apply or could not be read. When the developer reads results from the Compliance API endpoint, any control whose `rating` is `descriptive` should be left out of the denominator and displayed as unrated, neither as a pass nor as a failure.